Two failures in Claude API federation on Azure share one cause. In the first, a token is issued but misses the Anthropic federation rule's `oid` match, because the request quietly fell back to the resource's system-assigned identity. In the second, on a resource with no system-assigned identity, the token request itself stops working after another user-assigned managed identity joins the first. Both occur when the request doesn't name its identity. Azure's advice is to name it every time, by adding `client_id=<IDENTITY_CLIENT_ID>` to the token request.